**Q: Can my MCP App attach something other than text, like an image, when it messages Claude? And what if the text field is empty when the user clicks send?**

Stick to text. The `content` you pass to `app.sendMessage` should hold `text` blocks that aren't blank, each shaped like this in TypeScript:

```ts
{ type: "text", text: "Plan three dinners from this shopping list: milk, eggs, rice, and spinach." }
```

Claude can refuse a message that contains any other kind of block, so adding a non-text block puts the whole message at risk. The empty case is firmer: Claude refuses a blank message. If your app builds the message from user input, check that there is text in it before calling `app.sendMessage`.